A research librarian checking a colleague's saved study research notices that it lists only a handful of trials and quotes only short pieces of agency guidance. She asks whether something was lost by mistake.

The trimming is deliberate. The clinical-trial-protocol skill in Anthropic's anthropics/healthcare GitHub repository follows a data minimization strategy in which each step summarizes aggressively.

Each step keeps the top results (5-10 at most), key facts and IDs such as NCT numbers and endpoint types, and a concise rationale of 2-3 sentences. NCT numbers are the IDs by which similar trials are listed.

Three things are discarded. Raw query results from the MCP server, which the skill requires for protocol research, are dropped because they are not needed after analysis. Lower-ranked search results are dropped too. Full FDA guidance text is also removed, with only excerpts and citations kept.